# Five Mistaken Beliefs About What Claude Sonnet 5 Takes In and Puts Out

**"A 1M-token context window allows a 1M-token reply."** The two limits are separate. Claude Sonnet 5 has a context window of 1M tokens, while its output on the synchronous Messages API stops at 128K tokens.

**"The 300K output limit works on any request."** It applies to the Message Batches API only, it is a beta, and it requires the `output-300k-2026-03-24` beta header. A synchronous call to Claude Sonnet 5 keeps the 128K limit.

**"That header is unique to Claude Sonnet 5."** Nine models support up to 300k output tokens with it on the Message Batches API. Besides Claude Sonnet 5, they are Claude Sonnet 5.5 and Claude Sonnet 4.6; Claude Opus 5.5, Claude Opus 5, Claude Opus 4.8, Claude Opus 4.7, and Claude Opus 4.6; and Claude Haiku 5.5.

**"A million tokens is three quarters of a million words."** About 750k words per 1M tokens describes models that came before the current tokenizer, which arrived with Claude Opus 4.7. A tokenizer is what divides text into tokens, and on the current one 1M tokens holds roughly 555k words, or 2.5M Unicode characters.

**"A model that accepts images also produces them."** Claude Sonnet 5 accepts text and images, and what it returns is text.

One further limit concerns knowledge rather than size. The reliable knowledge cutoff, meaning the date through which a model's knowledge is most extensive and reliable, is January 2026 for Claude Sonnet 5. Its training data cutoff falls in the same month. Neither should be confused with the release date of June 30, 2026.